An architecture firm's developer has added an `auth` route to the firm's MCP tunnel so that Claude Enterprise can reach its private identity provider. Before rolling it out, he recalls that a colleague replaced the proxy's certificate with one naming only the drawings server's hostname.

A new route produces a new tunnel hostname, such as `https://auth.abc123.tunnel.anthropic.com` for a route named `auth`, and the proxy's server certificate has to cover it. What to do depends on the kind of certificate:

* **A wildcard certificate**, such as the one from the setup component, already covers the route's new hostname.
* **Any other kind** must be renewed with a certificate that also covers the new hostname.

The firm's certificate isn't a wildcard, so he renews it with one covering both the existing hostname and the new one, then applies the change to the running tunnel stack.